**What's in the memory-seed/incidents folder of the "Ship Your First Managed Agent" workshop? Are those real outages?**

They aren't real. The "Ship Your First Managed Agent" workshop, part of Anthropic's cwc-workshops repository on GitHub, is built around an on-call dashboard for a fictional e-commerce stack, and `memory-seed/incidents` holds sample write-ups of past incidents for that invented system.

One example is `2026-03-03-INC-2190-inventory-cold-cache.md`, titled "INC-2190: inventory p99 latency (2026-03-03)". The term p99 latency means the response time that 99 percent of requests stay within. This made-up write-up has four short parts: the root cause, how the team spotted the problem, the fix, and the lesson.